The Ask Claude button in the corner of a Claude Academy page lets a user put a question to Claude, and the search box can do the same. From either place, the question is matched to pages the way semantic search does it, by meaning, with the text sent to Google Cloud. This holds if semantic search is available for the user's organization. Anthropic lists its service providers, of which Google Cloud is one, at trust.anthropic.com/subprocessors.